**The default of `OTEL_EXPORTER_OTLP_PROTOCOL` in Claude Code**

`OTEL_EXPORTER_OTLP_PROTOCOL` selects the protocol that Claude Code's OTLP telemetry exporter uses. On Claude Code v2.1.323 or later, it defaults to `http/protobuf` when the endpoint is a valid `http://` or `https://` address. That default doesn't suit a gRPC collector: for an endpoint such as `http://localhost:4317`, the variable has to be set to `grpc` explicitly. The default requires v2.1.323 or a newer version.

```bash
export OTEL_EXPORTER_OTLP_ENDPOINT=http://localhost:4317
export OTEL_EXPORTER_OTLP_PROTOCOL=grpc
```